**ZDR status of context editing: eligible outright, or are there caveats?**

Eligible, with one caveat. Context editing on Claude Platform, the beta feature that clears old tool results and thinking blocks from a growing conversation, is eligible for zero data retention (ZDR). The caveat is that restrictions apply to Covered Models, so check whether the model you call falls into that category.

As for how the edits happen, both kinds, tool use clearing (`clear_tool_uses_20250919`) and thinking clearing (`clear_thinking_20251015`), are applied in real time. The feature is enabled with the beta header `context-management-2025-06-27`.